The first trial call from a ski-school lesson planner came back with a sensible answer, and the developer is tempted to call it done. Nothing in the reply shows which of her two organizations was charged.

That is expected with Linked billing, the beta Claude Platform OAuth feature that bills Claude API requests to a customer's Claude organization. A billed request that succeeds returns a normal response that doesn't say who paid. Testing happens in the Claude Console, in two steps. First, she confirms that the test customer, her second organization, is linked: her User profiles page and the app's **Overview** tab show this. Second, she checks the bill, using the test customer's Linked platforms page and her own User profiles page. The test customer pays real money for these requests. When both checks pass, she publishes the app so that ski schools can link it.